**Two Kinds of Content in the Chief of Staff CLAUDE.md**

The file `claude_agent_sdk/chief_of_staff_agent/CLAUDE.md` in Anthropic's claude-cookbooks GitHub repository carries the title "CLAUDE.md - Chief of Staff Context". It serves as the project context file for the example Chief of Staff agent among the Claude Agent SDK recipes. Its headed sections fall into two groups: business background and tooling.

| | Business sections | Available scripts |
|---|---|---|
| Headings | Company overview, financial snapshot, team structure, key metrics, current priorities, compensation benchmarks, board composition, competitive landscape, recent decisions, upcoming decisions, risk factors | Available scripts |
| Subject | TechStart Inc, a made-up company | The script simple_calculation.py |
| Nature of the content | Sample data | A description, a location and usage notes for the script |

Eleven business headings describe TechStart Inc. Because the company is invented for the example, the numbers, named people and decisions under those headings are illustrations that give the agent a business to reason about.

The available scripts heading holds information of a different kind. It lists simple_calculation.py, which the file places at `./scripts/simple_calculation.py` and describes as a quick financial metrics calculator for runway and burn rate analysis. In plain terms, the script concerns how fast a company spends its cash, which is its burn rate, and how long that cash will last, which is its runway.